Claude Ship's November 23, 2026 announcement included a case from Anthropic's own work. A customer was confused because the Analytics API documentation implied that an Admin key could pull Pro and Team usage. A product manager asked Claude Tag whether a fix was in flight, and Claude Tag opened one. Code Review found nothing blocking, a docs reviewer signed off, Claude Approvals passed, and the fix merged that same evening.